# Review notes on a supplier-research agent that uses async tools

A teammate proposed a Claude Managed Agents agent (beta, header `managed-agents-2026-04-01`) with async tools, where scripts make tool calls during the session. A custom tool looks up a supplier and returns the address of its catalog, and the agent reads the catalog with web fetch. The team traces sessions with OpenTelemetry, which records operations as timed spans. The review raised four points.

**"The agent fetches whatever link the lookup tool returns."** Web fetch does work in sessions with async tools. The weak step is the handoff: a URL that arrives inside a custom tool's result might not be counted as a URL that appeared in the session. The plan shouldn't depend on it being counted.

**"The application will forward every returned link to the agent."** Forwarding uses the right mechanism but skips a step. When the agent must fetch such a URL, the application first confirms that the URL is one it expects, for example an address on that supplier's site. Only then does it send the URL in a `user.message`.

**"An alert fires when a script's span is missing."** This alert would fire for every script. OpenTelemetry spans are supported with async tools, but scripts don't get a span. A call that has no event doesn't get one either, so the number of spans is not a reliable count of calls.

**"Total time is model time plus tool time."** The sum can come out too high. When the API runs a call, that call's span can overlap model requests, so adding the durations can count the same seconds twice. The reviewer asked for a calculation that uses each span's start and end times.